**Claude in Chrome: general availability**

Claude in Chrome became generally available with Claude Code 2.1.198. That version was released on July 1, 2026, and it listed the move to general availability among its changes. Running `claude --version` shows which Claude Code version is installed, so it can be compared with 2.1.198.